**What does top-level `cache_control` do in the Claude Python SDK?**

*Saw this argument on `client.messages.create` and I'm unsure what it caches.*

Passing `cache_control={"type": "ephemeral"}` enables automatic prompt caching. Every request caches the conversation so far, and the following one reads the unchanged prefix. Appending a system message preserves that read, since earlier turns remain byte-identical.

```python
client = anthropic.Anthropic()

response = client.messages.create(
    model="claude-opus-5-6",
    max_tokens=1024,
    cache_control={"type": "ephemeral"},
    messages=[
        {"role": "user", "content": "Draft a query for active accounts."},
        {"role": "assistant", "content": "SELECT * FROM accounts WHERE active = true;"},
        {"role": "user", "content": "Now filter by region."},
        {"role": "system", "content": "From now on, write all SQL as parameterized queries."},
    ],
)
```

A conversation this short is under the minimum cacheable prompt length, so `cache_creation_input_tokens` and `cache_read_input_tokens` stay at 0 until it grows.